Content that Anthropic holds past standard retention as evidence for a child safety (CSAE) report is labeled with the reason code `csae_report` in Claude Platform's Access Transparency events. Content held during a Trust and Safety investigation of a policy violation is labeled `policy_violation_investigation`. An organization reading its Compliance API Activity Feed finds the label in `reason_code`; among the four available codes, this pair refers to preservation rather than viewing.